Between meetings, product counsel Wen gets a Slack message from a designer asking whether the team may rename a button on the checkout page. It is the ninth small question of the day, and none of them justifies a full review.

For questions of this size, the Product Legal plugin in the Claude marketplace includes the is-this-a-problem skill. It gives a fast answer to the quick Slack question by pattern-matching against the user's risk calibration, which the plugin learns in its cold-start interview, where it reads past reviews.

The skill is meant to be used when the user says things such as "is this a problem", "quick question" or "can we do X". Wen could open with "quick question" and describe the button change. The Product Legal listing says the plugin answers "is this a problem?" questions in minutes.